`bond_price` is the tool that the LSEG Financial Analytics Plugin's `/analyze-bond-basis` command uses on the cheapest-to-deliver (CTD) bond. Claude is told to call it with the CTD identifier that `bond_future_price` returned in the previous step. From the response it extracts clean and dirty price, yield, duration, DV01 (value change per basis point), accrued interest and coupon. It then computes gross basis, invoice price, carry and net basis.